**Where the Anthropic TypeScript SDK keeps platform and tool-runner tests**

To find a test for one of the platform packages of the Anthropic SDK for TypeScript, look in `packages/<name>-sdk/tests/`. End-to-end tests of the tool runner normally run without calling the real API, because they play back recorded `nock` fixtures, stored decompressed in `tests/lib/tools/nockFixtures/`. According to the repository's CLAUDE.md, real API traffic from these tests happens only during a re-recording, which is switched on with `NOCK_RECORD=true`.